**`extract` and `copy` jobs in BigQuery**

`extract` is the BigQuery job type that exports a table to GCS. Its key fields are `sourceTable`, `destinationUris`, `destinationFormat` and `compression` (`GZIP` or `NONE`), and a `*` in the URI produces sharded output:

```
destinationUris:["gs://bucket/prefix-*.csv"]
```

`copy` is the table-to-table job type. The bigquery-api skill in claude-tag-plugins lists its key fields as `sourceTable` or `sourceTables[]`, `destinationTable`, `writeDisposition` and `operationType`, the last of which takes `COPY`, `SNAPSHOT`, `RESTORE` or `CLONE`.